A 402-line inventory agent is the starting material for an exercise in learning by doing. Attendees take over this existing agent, break it apart live on Claude Managed Agents, and follow each change with a run of evals (evaluations) so they can see what flips. This inherit, decompose and evaluate sequence is the format described for the Code with Claude session on composing multi-agent systems with skills and MCP.